**One cause per diff**

"One cause per diff" is the working rule for repairing preserved-thinking prefix mismatches on the Claude API, the failures that occur when code changes the conversation before a replayed `thinking` block. Each code change addresses a single cause, and the measurement is run again after it. Two causes fixed in the same diff cannot be attributed separately, and neither can be reverted without the other.